The feature-risk-assessment skill belongs to the Product Counsel plugin (`product-legal`) in Anthropic's `claude-for-legal` GitHub repository. It produces a standalone risk assessment of one feature or product area, going deeper than the plugin's launch review. It comes into play when that review has turned up something needing more than a line item. The analysis is structured around four questions: what could go wrong, how likely it is, how bad it would be, and what mitigates it. Like every output of the plugin, the assessment is a draft for attorney review and not a legal conclusion.